A designer gets only vague reactions when she shows users sketches of a product, and she asks whether skipping the sketches is realistic. Adalat AI's Zero-to-One Initiatives team, the nonprofit's rapid prototyping arm, works that way. It staffs each initiative with a single engineer using Claude Code and runs 3 to 4 initiatives in parallel, each delivering a fully functional product within 30 days. CTO Arghya Bhattacharya said in Anthropic's case study: "Not mockups or wireframes, actual working products that we put in front of court users to get real feedback." He said the team skips the intermediate step of showing designs, so users "can play around with a living product and give us concrete, grounded feedback."